**Q: I've been handed a `wss://` address and a token for an MCP server. How do I get that into Claude Code?**

A `wss://` address is a WebSocket endpoint, which you configure as JSON with `"type":"ws"`, either in `.mcp.json` or through `claude mcp add-json`:

```bash
claude mcp add-json socket-server \
  '{"type":"ws","url":"wss://mcp.example.com/socket","headers":{"Authorization":"Bearer YOUR_TOKEN"}}'
```

Headers are the only way to authenticate to a WebSocket server. A static token goes in `headers`, as shown above; if the token should be generated at connect time, use `headersHelper`. The `--transport` flag of `claude mcp add` doesn't accept `ws`, and a server that needs OAuth or MCP events should use HTTP instead.